Buried in the roadmap of a school-newsletter generator is a small item: an advanced panel, off by default, where staff could type standing directions for the AI, such as "always end with a riddle." The product manager argues that few users will enable it, so the app should keep its non-promptable status on Claude Platform.

A non-promptable offering needs limits that the product enforces, and one guardrail for limiting instructions is that the builder writes every instruction. End customers shouldn't be able to add "custom instructions," even as an option. An off-by-default switch is still an option, so the panel conflicts with this guardrail however many people use it. To follow the guardrail, the team drops the free-form panel and keeps authoring everything Claude is told. The same rule covers letting end customers change the system prompt or choose Claude's tools.